A solutions engineer deploying a regulation digest for a manufacturer's legal department notices that the agent is instructed to put a block of legal labeling at the top of its output. She did not write that wording and wonders who should approve it.

In Reg Monitor, from Anthropic's claude-for-legal repository, the label is the work-product header. The headless append in `agent.yaml` instructs the agent to prepend that header, and the wording comes from the team's own configuration.

The README's adaptation notes name the approver: "Verify the header language with your GC before turning this on." GC is the general counsel. The engineer should therefore find the header text in the configuration, send it to the manufacturer's general counsel, and wait for confirmation of the language before enabling it.